**Agent teams**

Agent teams are a Claude Code CLI feature for coordinating multiple Claude Code instances. The instances have shared task lists and can message one another directly. One session acts as the team lead and coordinates work across independent teammates. Agent teams are not directly configured via Claude Agent SDK options, which sets them apart from subagents, hooks, and MCP, each of which has its own SDK parameter (`agents`, `hooks`, and `mcpServers`).